Cox Communications ran field sales on fairly manual effort before it rebuilt its sales process with AI. A seller would open Salesforce, look up each prospect by hand and put together a prep sheet, which was sometimes printed and carried to meetings. The June 29, 2026 Claude case study identifies the underlying data as the real problem: lead lists were only about 13% accurate and costly to build, so sellers and marketers pursued prospects that led nowhere.